**Q: Three jobs on my list: revise a sales deck, edit a Word report, and analyze a budget spreadsheet. Which Claude API Skill goes with which?**

Anthropic provides a pre-built Agent Skill (ready-made specialized expertise for Claude) for each of those Office formats:

| Job | Skill ID | What it does |
|---|---|---|
| Sales deck | `pptx` (PowerPoint) | Creates and edits presentations |
| Word report | `docx` (Word) | Creates and edits documents |
| Budget spreadsheet | `xlsx` (Excel) | Creates and analyzes spreadsheets |

You name the Skill in the `container` parameter of a Messages API request. In Python, the PowerPoint version looks like this:

```python
container={
    "skills": [{"type": "anthropic", "skill_id": "pptx", "version": "latest"}]
}
```

Skills also require the code execution tool in `tools`, and a model that supports it.